**What a bare tool result means, and two ways to flag an error**

A tool result with only content and no markers tells the Claude API that the call has ended:

```json
{ "type": "tool_result", "tool_use_id": "toolu_01", "content": "227 passed, 1 failed: test_login" }
```

That block is the same as one with `status: "completed"`. For an error ending there are two interchangeable forms, `is_error: true` and `status: "failed"`. Code that builds result blocks has to emit at most one of them, because a `tool_result` may never contain `status` and `is_error` together, whatever values they hold.